**My understanding is that the ready-made artifacts in Claude for Legal are fixed templates, and that only the legal team can see them. Correct?**

No, on both counts. Claude for Legal includes ready-to-use artifacts for legal work, and teams can adapt them with their own data and connectors, the links between Claude and the tools a team already uses. Teams can also share the artifacts across the business, so they are not confined to the legal department. Anthropic announced them in "Introducing artifacts for legal work." A companion resource, "How legal teams can get started with Claude," shows how the ready-to-use artifacts get a team started quickly and how Claude works in Word and Outlook.